**Q: Do connector calls in Claude Desktop on Claude for Government go through the sandbox VM, or out through Anthropic's service?**

Neither. In Claude Desktop on Claude for Government, connectors are called by the desktop application itself, which runs outside the sandbox virtual machine used for shell commands and model-written code in Chat and Cowork. Both kinds of connector, the built-in Microsoft 365 connector and any connector an administrator adds, contact their endpoints straight from the user's device. If the workstation has a system proxy configured, those calls pass through it. When you map traffic for a review, treat connector requests as originating from the endpoint device rather than from the sandbox.